**What lets a Managed Agents agent run on its own**

Running an agent autonomously in the Claude Managed Agents beta takes more than the agent itself: it also needs an environment, credentials and a set of initial events, and a schedule can be added, though it is optional. An example is an agent that compiles yesterday's orders into a report every weekday morning. The resource that ties an agent to those pieces, as one configured instance of that agent, is called a deployment.